An agent in Claude Managed Agents (beta) is a persistent object that holds a model, system prompt and tools. It is created once and referenced by ID from then on. In the Anthropic Java SDK, `client.beta().agents().create` returns the agent, and `agent.id()` gives the value to store. Every later `client.beta().sessions().create` call receives that stored ID.

```java
var agent = client.beta().agents().create(AgentCreateParams.builder()
    .name("Coding Assistant")
    .model(BetaManagedAgentsModel.of("claude-opus-5-6"))
    .system("You are a helpful coding assistant.")
    .build());
var storedAgentId = agent.id(); // keep this for later sessions
```